Claude Opus 5.5 was tested across GitHub Copilot CLI and VS Code by the author of a testimonial on Anthropic's Claude Platform page. According to that account, the model used among the fewest tokens and steps the testers measured. In VS Code specifically, it solved more terminal tasks than Opus 5 in less than half the steps.